Connecting to Postgres raises several questions: whether to use the direct address or the pooler, how TLS fits in, how to use a role limited to reading, and what to make of a connection error. For Postgres on PlanetScale, Supabase, Neon, AWS RDS or one's own server, the Supersql plugin in the Claude marketplace covers them in its supersql-connect-database skill.